Section 9.2 of the protocol template in Anthropic's clinical-trial-protocol skill (repository anthropics/healthcare) lists inputs that a sample size determination must specify. Five of them are the outcome measure used for the calculations, which the template says is almost always the primary variable; the test statistic; the null and alternative hypotheses; the Type I error rate, called alpha; and the power level, for which the template gives 80% power as an example.